In a book publisher's rights department, a lawyer reads Claude's summary of an author contract, sees "translation rights revert after five years," and then spends twenty minutes hunting through the original to confirm it. The developer who built the tool considers writing a text-matching script to locate supporting passages.

A prompt change addresses the need more directly. Claude can be prompted to include accurate citations for all the legal points a summary references. The developer adds an instruction such as: "For every legal point you mention, cite the clause of the contract that it comes from."

Citations make it easier for legal professionals to review and verify summarized information, so the lawyer can go straight to the cited clause. Proper attribution is also crucial in legal summaries generally, both for credibility and for compliance with legal standards.